# Decision guide: which Sales plugin skill to use in Claude Cowork

The Sales plugin for Claude Cowork covers prospecting, crafting outreach, building deal strategy, prepping for calls, managing pipeline, and writing personalized messaging. Its skills have slash-command names. It includes `/pipeline-review` and other account-health skills, which come structured to score a book of business and flag the accounts at risk.

| Your need | What to use | What you get |
|---|---|---|
| Know which deals deserve attention this week | `/pipeline-review` | An analysis of pipeline health with prioritized deals, flagged risks, and a weekly action plan |
| Get ready for one sales conversation | `/call-prep` | Account context, attendee research, and a suggested agenda |
| Have the whole segment audit renewals by your team's standards | A customized skill | A skill that carries your scoring rubric, usage thresholds, and save-play library |

**Scope separates the first two.** `/pipeline-review` looks across the pipeline, while `/call-prep` serves a single sales call.

**Standards separate the stock skill from a customized one.** A plugin skill is only a starting point. When your team has its own practices and expertise, change the skill in conversation, or save the work you just did as a skill of your own:

```
Make what we've done in this task so far into a skill, or edit the /pipeline-review skill with my feedback.
```

A few minutes of conversation is enough, and the skill runs with your standards from then on. It can then be shared, so that every customer success manager (CSM) and account executive (AE) in the segment runs the same renewal audit.